Lowering `max_tokens` in a Claude API request can break extended thinking that worked before. Say the thinking budget is 3000 and `max_tokens` drops from 6000 to 3000: the two now match, and the call fails with a 400 `invalid_request_error`. Going lower still fails the same way, because `max_tokens` must be strictly larger than `budget_tokens`. This matters only on models that accept `budget_tokens`. On Claude Opus 5.6, Sonnet 5.6, Opus 5.5, Opus 5, Fable 5/5.1/5.2 and Opus 4.8/4.7, an enabled budget is itself a 400, and adaptive thinking replaces it.